At a bicycle-sharing operator, every internal tool reaches language models through one wrapper that the platform team built on Amazon Bedrock's Converse API. A developer wants Claude Haiku 4.5 to condense mechanics' repair notes into one-line status updates, and she would rather not write a second client for a single model.

She can keep the wrapper. Converse and InvokeModel are the two APIs of Amazon Bedrock's `bedrock-runtime` endpoint, and Claude Haiku 4.5 is available on that endpoint. Models there are named with Bedrock-style IDs, so the value that she hands to the wrapper is:

```
global.anthropic.claude-haiku-4-5-20251001-v1:0
```

Claude Haiku 4.5 is a legacy model that is still available. Claude Haiku 5.5 is the current Haiku model, and Anthropic suggests considering a migration to it.